The Zoom Plugin is a Claude plugin for developers who build on Zoom. Its listing in the Claude plugin marketplace, at claude.com/marketplace/plugins/zoom-plugin, describes it as a tool for planning, building, and debugging Zoom integrations. Five kinds of integration work fall within its stated scope: REST APIs, SDKs, webhooks, bots, and MCP workflows. The plugin therefore covers the design stage of an integration, its construction, and the troubleshooting of it.